Client/UI is the first layer in the light-theme palette of the code-map template in Anthropic's Playground plugin, a template for interactive HTML diagrams of codebase architecture. The layer covers React components, hooks and pages, and its nodes (the boxes that stand for components) are filled with #dbeafe (blue-100). The template's sample node uses this same value for the client layer:

```javascript
{ id: 'api-client', label: 'API Client', subtitle: 'src/api/client.ts',
  x: 100, y: 50, w: 140, h: 45, layer: 'client', color: '#dbeafe' }
```